**Q: What did Anthropic's Morgan Stanley customer story report, in brief?**

Anthropic's article "Morgan Stanley works with Claude to investigate financial differences and help fund administration," dated December 18, 2026, reported that Morgan Stanley worked with Anthropic to create AI agents that trace information and investigate exceptions. The stated result was more time for finance and fund specialists to spend on work that requires their judgment. The article covered two parts of the firm. One was the finance team, whose controllers look into records that don't match when the books close each month. The other was Morgan Stanley Fund Services, which provides back-office operations for hedge funds.